`time_bucket_width=1h` splits Usage and Cost Analytics API (beta) results on Claude Platform into hourly buckets. The two other widths are `1m` for minutes and `1d` for days, and all buckets follow UTC. The resulting series can have holes for two reasons. A bucket with no usage or cost produces no row, and a recent bucket might have no rows because its data hasn't arrived.

```text
GET /v1/organizations/analytics/usage?starting_at=2026-09-01T00:00:00Z&ending_at=2026-09-02T00:00:00Z&time_bucket_width=1h
```